**Adding a value to a project tag key, and listing its values**

A new value for a project tag key is added with a POST to /v1/organizations/apps/project_tag_keys/{project_tag_key_id}/values, and a GET to the identical path shows the values the key already has. In the Anthropic Python SDK, both beta calls live on the nested `values` resource and need `project_tag_key_id` as their first argument. Adding is `values.create`, which yields a `BetaProjectTagValue`. Listing is `values.list`, which yields a `SyncPageCursor[BetaProjectTagValue]`.

```python
values = client.beta.organization.apps.project_tag_keys.values
created = values.create(project_tag_key_id, **params)
existing = values.list(project_tag_key_id, **params)
```